The owner of a pet-sitting marketplace tells his developer, "Make sure the profile-writing feature never costs too much." The developer responds by slowing down how often the feature calls the Claude API, and the two of them think they have agreed on the same thing.

They are talking about two different Claude API limits. A spend limit is counted in money: it sets the maximum monthly cost that an organization can incur for API usage. A rate limit is counted in requests: it sets the maximum number of API requests that an organization can make over a defined period of time.

The owner's concern belongs to the spend limit. Its setting is under Spend limits in the Claude Console (`platform.claude.com/spending/spend-limits`), where the organization can view its monthly cap and set its own limit. Current rate limits appear at `platform.claude.com/spending/rate-limits`.